**A conversation about the missing undo button**

Two engineers were building an admin screen for a Claude Managed Agents memory store, the beta feature that persists an agent's notes (memories) across sessions.

**Priya:** I want an Undo button. Which endpoint restores a memory?

**Marek:** No endpoint is dedicated to that. Undo is two calls of your own. You retrieve the memory version you want, meaning the `memver_...` snapshot, and then you write its `content` back.

**Priya:** Write it back with create?

**Marek:** Not while the memory is live. Create, `POST /v1/memory_stores/{memory_store_id}/memories`, puts a new memory at a `path` and never overwrites. An existing memory is changed through update, `POST /v1/memory_stores/{memory_store_id}/memories/{memory_id}`, which finds it by ID. In Python the rollback looks like this:

```python
version = client.beta.memory_stores.memory_versions.retrieve(
    version_id,
    memory_store_id=store.id,
)
client.beta.memory_stores.memories.update(
    mem.id,
    memory_store_id=store.id,
    content=version.content,
)
```

**Priya:** Suppose someone pressed Delete instead. Are the snapshots gone too?

**Marek:** They survive the delete, since versions belong to the store and not to the memory. The audit trail covers deleted memories. That is the case where the second call becomes create:

```python
client.beta.memory_stores.memories.create(
    store.id,
    path="/conventions/naming.md",
    content=version.content,
)
```

**Priya:** So Undo always works.

**Marek:** It works as long as the version you want is still retained. Past versions might be deleted after 30 days, so the button can't promise to revive any deleted memory forever.

**Priya:** Our Delete dialog says "erases all traces."

**Marek:** Change that wording. Delete leaves the old content readable in history. Scrubbing sensitive content from a version is the job of redact on the version endpoints.